**Reference card: effort, thinking and the output limit on Claude Sonnet 5.5**

Effort (`output_config.effort` in the Messages API) trades thoroughness against token use. Claude Sonnet 5.5 accepts all five levels: `low`, `medium`, `high`, `xhigh` and `max`.

**Starting level.** Begin at `high` when the workload is neither agentic nor sensitive to latency. Chat and similar latency-sensitive traffic should begin at `medium` or `low`. Adopt `xhigh` or `max` only after your evals demonstrate a quality gain.

**Output limit.** Size the limit for the model's thinking plus its reply. Thinking is charged against the limit even when its content never comes back to you. The field name depends on the SDK language:

| Language | Field |
|---|---|
| Python | `max_tokens` |
| Java, PHP | `maxTokens` |
| C#, Go | `MaxTokens` |

**Answering without thinking first.** Send `thinking: {"type": "between_tools"}`. The value `"disabled"` is not the one to use on this model. Adaptive thinking is the default mode.

| Situation | `between_tools` | What to use |
|---|---|---|
| `low`, `medium` or `high` effort | Works | Either mode |
| `xhigh` or `max` effort | 400 error | Adaptive thinking |
| Per-message effort at a different level | 400 error | Adaptive thinking |

**Changing effort during a conversation.** On supported platforms, a per-message `output_config` moves Claude Sonnet 5.5 to a new level partway through and leaves the prompt cache intact. An application that wants a different level on each turn has to run adaptive thinking, because `between_tools` fixes the level for the conversation.